Retry logic that appends a truncated reply to the history and immediately calls the Claude API again can fail. If the reply stopped while Claude was still reasoning, the request now closes on a thinking block. The retry should either follow that message with a `user` message, or discard it and repeat the request with a larger `max_tokens`. Without one of those steps, the API answers with the 400 error "messages.{i}: The final block in an assistant message cannot be `thinking`."